**Q: Probably a naive question, but is someone at Anthropic reading each prompt I send through Claude Platform to check it for misuse?**

No. The check has two stages, and the first involves no people. Automated safety monitoring systems examine prompts and responses for misuse, and because that step is fully automated, nobody sees your content during it.

People come in only at the second stage, called Anthropic Human Review. A small, specialized team of approved Anthropic reviewers can look at what the automated monitoring finds, and it is the only team that reviews those findings. It does so only while Anthropic Human Review is on for the workspace. Review is on by default for new workspaces that use Anthropic-managed storage.